Leila maintains an older in-house tool server that Claude Code reaches over MCP, the open standard for connecting Claude to outside tools. Her team's launch script has long pinned Claude Code to its older way of connecting, and she wonders whether that line still does anything after the latest update.

The line in question is this one:

```bash
export MCP_SDK_GENERATION=v1
```

It still has an effect, but a different one. In Claude Code 2.1.323 (November 12, 2026) the v1 MCP client was removed. Setting `MCP_SDK_GENERATION=v1` changed to run the v2 MCP client in a compatibility mode, which uses the earlier handshake and relaxed OAuth sign-in checks.

Leila can keep the variable if her server depends on the earlier handshake. She should know that the code talking to her server is now the v2 client in compatibility mode, since the original v1 client is gone.